# Review comments on a maintenance plan for the Claude Cowork EDR sensor

An admin drafted this plan for an endpoint detection and response (EDR) sensor in the virtual machine (VM) that Claude Cowork runs on users' computers, a beta integration for Team and Enterprise plans.

> 1. Deploy the signed package once and leave it.
> 2. Treat later sensor updates as verified by the signature.
> 3. Test only at the initial rollout.
> 4. To roll back, delete the MDM settings.
> 5. Budget nothing.

**Line 1.** Signatures expire within two years. Add a task to obtain a re-signed package from the vendor, who maintains it, and to deploy that package.

**Line 2.** The signature applies to the package file alone. Updates that the sensor downloads afterward are not covered by it.

**Line 3.** The organization is responsible for the EDR software, which means testing before deployment and again after any update to Claude or to the EDR software. Anthropic is not responsible for claims that arise from a failure to test. Claims arising from the EDR software fall to the organization, as its agreement with Anthropic describes.

**Line 4.** Deleting the mobile device management (MDM) settings leaves an already installed sensor in place. The effect is that Claude stops running the package at later VM starts, so this line can't be described as an uninstall.

**Line 5.** Anthropic doesn't charge extra for the integration while it is in beta, but the vendor may charge for the sensor. Ask the vendor for pricing before fixing the number.